**`/login` sessions and local OTEL configuration**

`/login` signs a developer in to the Claude apps gateway, and from then on their own OpenTelemetry (OTEL) configuration can't redirect Claude Code's exports. The variables the gateway pushes apply at the managed tier, so each overrides the value the developer set for it locally. In addition, with OTLP/HTTP export enabled, the CLI ignores any locally configured endpoint, whether or not the gateway pushed the telemetry variables. Exports go to the gateway unless a policy names your collector as the endpoint.